Four nearly identical functions clutter a youth soccer league's admin backend, one each for decks, spreadsheets, Word files and PDFs made by Claude. They can collapse into one, because Claude Messages API requests for these four Anthropic-managed Agent Skills have the same structure. Model, token limit, the single `skills` entry, the single user message and the code execution tool all stay put. The `skill_id` and the prompt are the only parts that differ.

```python
def make_file(skill_id, prompt):
    return client.messages.create(
        model="claude-opus-5-6",
        max_tokens=16000,
        container={
            "skills": [{"type": "anthropic", "skill_id": skill_id, "version": "latest"}]
        },
        messages=[{"role": "user", "content": prompt}],
        tools=[{"type": "code_execution_20260521", "name": "code_execution"}],
    )
```

With this Python SDK function, `make_file("xlsx", "Create a season standings spreadsheet with sample data")` handles standings, and passing `"pptx"`, `"docx"` or `"pdf"` covers the other formats.